A hotel group's concierge bot reaches its booking MCP server through a tunnel. The operations lead wants a single nightly job that keeps the proxy's TLS certificate fresh, but the first version produced a new certificate every night.

That is the default behavior of `setup renew-cert`, part of the setup component for MCP tunnels on Claude Platform (research preview). Its `--renew-before` flag defaults to `0`, which means always renew. Give it a duration, and the command skips renewal whenever the existing server certificate has more than that much time remaining:

```bash
docker compose run --rm setup renew-cert --output dir:/path --renew-before=720h
```

With `720h`, the run is a no-op as long as more than 30 days of validity are left, so the nightly schedule can stay as it is. Replace `dir:/path` with the real output directory, because `--output` is required outside a Kubernetes pod.